An events coordinator is setting up the master slide for a software launch. She has to choose what fills the background and what color the words will be, and she wants the lettering to contrast clearly with what is behind it.

The Tech Innovation theme, part of the theme-factory skill in Anthropic's anthropics/skills repository on GitHub, covers both choices. Dark Gray, hex code `#1e1e1e`, is for "Deep backgrounds." White, hex code `#ffffff`, is for "Clean text and contrast." The pairing fits the theme's description as bold and modern, with high-contrast colors for cutting-edge technology presentations.

Following those roles, she fills the slide background with `#1e1e1e` and sets the text to `#ffffff`. The theme's other two colors, Electric Blue and Neon Cyan, serve as primary accent and highlight.